Finding a definition or a reference by symbol, instead of by searching text, requires Claude to query a running language server. In Claude Code, the read-only tool that Claude uses for these lookups is named `LSP`. It depends on a code intelligence plugin for the language, for example `gopls-lsp` for Go, and on the server binary installed on the machine. Since Claude Code doesn't launch plugin language servers in cloud sessions, symbol lookup of this kind belongs to terminal sessions.